Controlling when an agent wakes up, what carries over between its runs, and how its work reaches the user takes architecture beyond the core agent loop. For always-on agents, which run indefinitely across many sessions, Anthropic breaks that architecture into five building blocks that it calls core primitives. They are the event inbox, timers, memory, permissions, and the outbox, as listed in William Hu's guide "Building always-on agents."